A `.ListAutoPaging()` method in the Anthropic Go SDK returns an iterator over every item of a paginated Claude API list and requests further pages by itself when they are needed. Three calls drive it: `iter.Next()` advances, `iter.Current()` gives the item at the current position, and `iter.Err()` is checked once the loop has finished.

```go
iter := client.Messages.Batches.ListAutoPaging(ctx, anthropic.MessageBatchListParams{
	Limit: anthropic.Int(20),
})
for iter.Next() {
	batch := iter.Current()
	fmt.Println(batch.ID)
}
if err := iter.Err(); err != nil {
	panic(err.Error())
}
```